`environments.WorkPoller` in the Anthropic Go SDK can be iterated by your own code for self-hosted managed-agents work. In that case turn `AutoStop` off and hand each item to the environment worker explicitly:

```go
worker.HandleItem(ctx, environments.HandleItemOptions{
	WorkID:         work.ID,
	EnvironmentID:  work.EnvironmentID,
	SessionID:      work.Data.ID,
	EnvironmentKey: environmentKey,
	WorkSecret:     work.Secret,
})
```

The session ID comes from `work.Data.ID`. When another process has already sent heartbeats for the item and you are taking over, pass the last `last_heartbeat` it got as `ExpectedLastHeartbeat`.